**Two files in turn one, a third in turn three: which number does Claude cite?**

Consider a Claude API conversation in which the first user message contains two document blocks and a later user message adds one more. A citation to that later document carries the number 2. Counting starts at 0 and continues through all messages in the request without restarting, so the earlier documents occupy positions 0 and 1. Code that numbers documents per message would pick the wrong file. The field holding this request-wide position is `document_index`.